The self-referential feedback loop of the Ralph Loop plugin for Claude Code has four properties, according to the plugin's README. The prompt never changes between iterations. Claude's previous work persists in files. Each iteration sees the modified files and the git history. As a result, the README says, Claude improves autonomously by reading its own past work in those files.